The research group at a cosmetics maker says that its project chats run to dozens of messages, but the company's usage report shows only a handful. Many of those chats move partway into a Cowork cloud session, a sandbox where Claude runs code.

The report reads the Get Chat Project Usage endpoint of the Claude Enterprise Analytics API, which left out some messages in project chats, for example those sent after such a move. On November 23, 2026, Anthropic announced a fix going live on November 24, 2026, to count most of those messages. As a result, `message_count`, `distinct_conversation_count`, and `distinct_user_count` can be higher, and more projects can appear in the results.

The fix covered data for November 20, 2026 (UTC) and later, so the developer should re-pull those days, whose counts can change. It did not recount earlier days.